`<w:ins>` and `<w:del>` are the Word XML elements that mark tracked insertions and deletions. Anthropic's docx skill tells Claude to wrap the affected runs in them and to give each wrapper three attributes: `w:id`, `w:author` and `w:date`. The two elements differ in one detail that matters when editing `word/document.xml` by hand. Inside `<w:del>`, the text element is `<w:delText>`, not `<w:t>`.